The Zoho Bigin connector for Claude can help manage four kinds of sales data: contacts, companies, deals and pipelines. Its Claude marketplace listing also says it can help create, update and retrieve customer records, and search for and retrieve customer information. In the marketplace, the connector is titled Bigin by Zoho CRM, where CRM means customer relationship management.